A developer at a small mapping startup wants Anthropic access limited to identity tokens that carry particular values: one is a piece of text, and the other is a true-or-false flag. He assumes both can go in the same list of required values.

Only the text value can. On an Anthropic federation rule, which binds an external OIDC identity to Anthropic, `match.claims` is a map of strings holding exact-match `{claim: value}` pairs. The pairs are checked against top-level claims of the verified JWT (JSON Web Token), and only string-valued claims can be matched this way. Non-string claims, such as his boolean flag, require `match.condition`, a CEL expression over claims. The `anthropic_federation_rule` data source in the Anthropic Terraform provider (public beta) exposes both fields as read-only, so he can confirm what an existing rule checks:

```hcl
output "claim_pairs" {
  value = data.anthropic_federation_rule.maps.match.claims
}
```